"Support triggering @claude from bot users" is an entry in the Claude Code GitHub Action roadmap, found in ROADMAP.md of the anthropics/claude-code-action repository. The action responds to @claude mentions on GitHub PRs and issues, and this entry was meant to allow automation and bot accounts to invoke Claude. The roadmap shows the entry struck through, as it does the item about seeing GitHub Action CI results.